Lucia manages software for a chain of garden centres that subscribes to an outside scheduling service with an MCP server. She would like the company's own login system to vouch for employees, so that store managers using Claude Desktop on 3P never deal with a separate connection step.

The boolean `oauth.enterpriseManaged` in the server's `managedMcpServers` entry does this. The organization's identity provider confirms each person to the server, so nobody presses Connect. If the provider cannot confirm someone, that person presses Connect.

Three values are required, all from the connector's service: `clientId`, one `authorizationServer`, and an API `scope`.

```json
"oauth": {
  "mode": "byo",
  "clientId": "<client-id-from-service>",
  "authorizationServer": ["https://auth.example.com"],
  "scope": "<api-scope-from-service>",
  "enterpriseManaged": true
}
```

The app's own sign-in must also qualify (`inferenceIdpOidc` or `bootstrapOidc`, suitably configured), and the identity provider must let that client connect to the service.